**I watch the session webhooks. What failures happen outside a session?**

My alerts for Claude Managed Agents are all `session.*` webhooks. We have scheduled runs and an MCP server connected with OAuth. Am I missing subscriptions for those?

**Answer:** Yes, three of them. Claude Managed Agents (beta) reports these problems under other prefixes:

| Problem | Webhook |
| --- | --- |
| A scheduled run fails to start a session | `deployment_run.failed`, `deployment.paused` |
| An MCP OAuth credential cannot refresh | `vault_credential.refresh_failed` |

Subscribe to both deployment webhooks for your scheduled runs, and to the vault credential webhook for the OAuth connection to your MCP server. Treat them like the session webhooks you already handle: verify the signature on each delivery, and keep in mind that a delivery can be missed.